A developer at a regional branch borrows his branch's `read:plugins` Admin API key to grab a plugin from a sister branch and receives a 404. On the Download Plugin Version Archive endpoint of Anthropic's Plugins API (Claude Enterprise only), the `organization_id` query parameter can point at another organization only with a `read:org_audit` or `read:compliance_org_data` key that was created for all of a parent organization's linked organizations. Any other key, his included, may pass nothing but its own organization's ID, and naming a different organization yields a 404.

To read the sister branch he needs such a parent-wide key, and the branch must be a child of that parent. One more rule applies: a key that has no organization of its own has to send `organization_id` on every request.